Someone who halts a long proof run just after the judge has set a more ambitious goal still has the already proved result on disk. At each raise, announced by a sentence beginning "Goal change: raised", the proof of the earlier goal is copied into one file, replacing any older copy. That file serves no other purpose: the run's deliverable is still proof.md and nothing afterwards reads the copy. Problems with a fixed claim never trigger a raise and never produce it. In `/math-proof:siege`, from Claude Code's math-proof plugin, its name is DIR/result-so-far.md, where DIR is the run directory.